**Telling `capp_` and `apr_` identifiers apart in Claude Tag**

An identifier such as `capp_011CZkZjLP1cWxj5EtMmdgbq` names a Claude Tag Bundle, while one such as `apr_01SvpyRQK3nN6eH9uhRA7n1q` names a Bundle Domain, which is a network rule of a Bundle. Editing that rule through the Claude API's beta Update Bundle Domain endpoint takes both values in the URL. The `capp_` value goes in the `bundle_id` path parameter, and the `apr_` value goes in `domain_id`.

```
POST /v1/organizations/claude_tag/bundles/capp_011CZkZjLP1cWxj5EtMmdgbq/domains/apr_01SvpyRQK3nN6eH9uhRA7n1q
```